**Local and remote video in the web Zoom Video SDK: a comparison**

The Zoom plugin, a partner-built Claude plugin in Anthropic's knowledge-work-plugins repository, has a Session Join Pattern that displays two kinds of video: the user's own and that of peers, meaning the other participants. Both rely on `stream.attachVideo()` at `VideoQuality.Video_360P`, which returns an element for the app to append to the page. They differ in what triggers the call.

| | Own video | Peer video |
|---|---|---|
| Trigger | The app awaits `stream.startVideo()` after joining | `peer-video-state-change` arrives with `action` equal to `'Start'` |
| ID attached | `currentUser.userId` | The payload's `userId` |
| Container | `my-video` | `video-${userId}` |

On the local side, `await stream.startAudio()` follows the video step. It sits in a separate try/catch block, which means that an error while starting video does not prevent the attempt to start audio.

On the remote side, the example labels `peer-video-state-change` critical for rendering, and it awaits `stream.detachVideo(userId)` for any action other than `'Start'`. Containers for new peers belong in the `user-added` handler, which receives an array of users. The `user-removed` handler also gets an array and detaches each departing user's video with `stream.detachVideo(user.userId)`. Changes such as a new name or mute state come through `user-updated`.

HD video is a matter for initialization. The example calls `await client.init(language, dependentAssets, options)` with `'en-US'`, `'Global'` and `{ patchJsMedia: true }`, and notes that `webrtc: true` is the option to enable for HD. Other values for `dependentAssets` are `'CDN'`, `'CN'` or a custom path.